Only `auto` and `none` are valid tool choice values in a Messages API request to Claude Sonnet 5.6. A request that carries `any` or `tool` can come back with a 400 error. Projects built on Claude Haiku 4.5, Claude Haiku 5.5, Claude Sonnet 4, Claude Sonnet 4.5, Claude Sonnet 4.6 or Claude Sonnet 5 should search for those two values before switching and replace them with an alternative, because Claude Sonnet 5.6 rejects forced tool use.